Kwame, a build engineer, wants his session startup script to learn who created each Claude Code cloud session. He was about to split the session's token on dots and decode the pieces by hand in Bash.

Claude Code ships a subcommand for this. In a self-hosted environment (public beta on Team and Enterprise plans), `self-hosted-runner decode-token` reads claims from the session JWT, the signed token whose `act` claim identifies the session creator. It looks for the token in three places, in this order: an argument, the `CLAUDE_CODE_SESSION_ACCESS_TOKEN` variable, then stdin. The runner sets that variable for wrapper scripts, so Kwame's wrapper can call it with no argument:

```bash
"$CLAUDE_RUNNER_CLAUDE_BIN" self-hosted-runner decode-token
```

One condition applies: if his runner sits behind a self-hosted Agent Proxy, `decode-token` needs a runner that registers directly.